**First-byte deadline: covered connections**

Claude Code's first-byte deadline, which aborts a request that gets no response headers, runs on the direct Anthropic API and on Claude Platform on AWS, including through an HTTPS proxy. It doesn't run when `ANTHROPIC_BASE_URL` or `ANTHROPIC_AWS_BASE_URL` routes those connections through a gateway. It is opt-in for a Claude apps gateway session, and opt-in on Amazon Bedrock with this variable:

```bash
export CLAUDE_ENABLE_BYTE_WATCHDOG_BEDROCK=1
```

Google Cloud's Agent Platform and Microsoft Foundry aren't covered.